**Q: I want my Claude Managed Agents agent to talk to GitHub's MCP server. Is that one config block somewhere, or several?**

It takes two objects. MCP (Model Context Protocol) servers supply external tools, and Claude Managed Agents divides the connection between the agent and the session. The agent, a persistent object you create once and reference by ID, declares the server: just a name and a URL, with no authentication. The session, created from that agent, attaches vaults, which are stores holding the credentials for those MCP server URLs.

In the Go SDK, where these APIs sit under `client.Beta`, the declaration goes in `MCPServers` on `anthropic.BetaAgentNewParams`, and the credentials arrive through `VaultIDs` on `anthropic.BetaSessionNewParams`.